The Claude for commerce blueprint, an open-source reference implementation of a shopping agent and a merchant agent on Claude, can become your own agent by either of two routes. On the first, the Claude Code plugin bundled with the blueprint builds the agent against your systems. On the second, you adapt the reference implementation by hand, implementing its backend interface over your services. The blueprint is meant to be forked and adapted in both cases. It is not a supported product or a hosted service.